**Worked example: two questions about one pull request**

Consider a startup whose AWS bill is paid from a fixed monthly ceiling funded by credits. An engineer opens a pull request that changes the company's Terraform files, which define its infrastructure as code. The startup has added AWS Startups Solution Architecture, a Claude marketplace plugin in which the AWS Startups Solution Architecture team offers technical AWS solutions for problems that startups get stuck on.

The first question is about the Terraform change itself. It falls to cost-regression-check, the skill intended for a company that pays AWS from a fixed monthly ceiling (credits often fund it) and asks about a pull request or another infrastructure-as-code change.

The second question is about the review process. The team wants an automated reviewer to post its verdict on pull requests under the reviewer's own identity. That case belongs to agentcore-patterns, which applies when an automated agent's output is published under its own identity and carries weight in another person's work. Here the verdict affects the work of the engineer who opened the pull request.

This second question lines up with one of the two example problems in the plugin's listing: running a judgment agent, such as a reviewer built on a large language model (LLM), inside a continuous integration (CI) path. The other listed example is separate from this scenario. It is multi-tenant SaaS isolation that is enforced in IAM, AWS's access management service, instead of in application code.